**Q: My Windows PC updated Office and my old chats in the Claude add-in for Outlook vanished, along with the skills I had uploaded. Has anyone else seen this?**

Yes, this matches a reported issue. After the September and October 2026 Microsoft 365 updates on Windows, some users were missing their chat history and their uploaded skills in the Claude add-in. It did not affect everyone, and the report was tied to those two updates on Windows. Anthropic said that it was working with Microsoft to solve the issue, and it pointed Claude for Outlook users to guidance on what they and their IT teams could do in the meantime.